**2 + 2 is one too many: planning pods for a two-cluster MCP tunnel**

Four pods is what two clusters produce when both keep the Helm chart's default, and a Claude Enterprise MCP tunnel permits only three tunnel clients in total, one for each pod or host. Splits such as 2 and 1, or 1 and 1, stay within the limit. If the existing cluster drops from 2 to 1, that change has to be applied there as part of the preparation. The Helm value that holds each cluster's number is `gateway.replicaCount`, chosen ahead of the new cluster's setup.